No fee per fetch does not mean no cost risk. When Claude retrieves content through the Claude API and that content enters the conversation context, it is billed at standard token rates, so something far larger than expected can use an excessive number of tokens. The remedy is to set a ceiling that suits what the application reads and what it can spend. For the web fetch tool, which has no additional charge of its own, that ceiling is set with `max_content_tokens`.